**We restored our database from yesterday's backup. Is it harmless to try the old Claude sign-in refresh tokens and see which ones still work?**

It carries a risk. Signing in with Claude (a Beta Service) rotates refresh tokens: every refresh response includes a new `refresh_token`, and the one that you sent stops working with no grace period. Any token in that backup that has been refreshed since yesterday is already dead.

Sending a replaced token can do more than fail. It might also end the newest tokens for that sign-in, so if you still hold current values somewhere, a replay could cost you those too. The same hazard is why an app should send one refresh at a time and never resend a `refresh_token` once a response has replaced it.